Four subjects stop being tested on their own in jurisdictions that move to the NextGen Bar Exam: Trusts & Estates, Family Law, Conflict of Laws and Secured Transactions. NextGen uses an integrated foundational concepts format, and its rollout starts in July 2026. These points are recorded in `bar-prep-questions`, a skill in the Law Student plugin of Anthropic's claude-for-legal repository, which has Claude confirm a student's exam structure before generating any questions.